**New to OpenTelemetry here. How do I get the Claude call to appear underneath my own request handler in a trace? My handler's span also says UNSET, which worries me.**

Make the call while your span is the current one. With the Anthropic Python SDK, whose tracing is in beta, and a tracer provider already configured:

```python
tracer = trace.get_tracer("otel-cookbook")
client = anthropic.Anthropic()

with tracer.start_as_current_span("answer_question"):
    reply = client.messages.create(
        model="claude-sonnet-5-5",
        max_tokens=200,
        messages=[{"role": "user", "content": "Why is the sky blue?"}],
    )
```

The SDK's `anthropic.messages.create` span becomes a child of `answer_question`. In production, that outer span is your request handler or background job.

`UNSET` is harmless. It means your code didn't set a status on its own span, and backends treat `UNSET` as success.